# How to Find the Right FDA Resource for a Drug or Biologic

The research reference of the clinical-trial-protocol skill, in Anthropic's anthropics/healthcare GitHub repository, pairs each FDA drug and biologics resource with a use. Start from the task at hand.

**To look up a product,** choose the database by purpose:

- Use the Orange Book to find the Reference Listed Drug (RLD) for a generic.
- Use the Purple Book for biologics and biosimilars.
- Use Drugs@FDA for approved drugs, their labels and their reviews.
- Use the NDC Directory for drug codes.

**To work through an IND (Investigational New Drug) application,** the skill lists six resources. One guidance helps determine whether an IND is required at all. The IND overview explains the process, and 21 CFR 312 sets out requirements and regulations. The content and format document supports preparing the submission, while another guidance covers IND safety reporting. Academic or investigator INDs have a sponsor-investigator document. For biologics IND guidance, look under the BLA pathway, where the entry "CBER INDs" sits.

**To check a regulation beyond the IND,** match the subject to its part:

| Subject | Citation |
|---|---|
| New Drug Application (NDA) | 21 CFR 314 |
| Biologics License Application (BLA) | 21 CFR 601 |
| Manufacturing (cGMP) | 21 CFR 210-211 |

**To prepare the filing format,** consult two entries. The eCTD (electronic Common Technical Document) page gives FDA's electronic submission standards, and the CTD organization guidance describes the structure of the Common Technical Document.